An MCP client has no advance notice that a server will turn its request into an asynchronous task, yet it can move from a multi round-trip input exchange to task handling without carrying state across. It manages this by looking at each response on its own and acting on the type declared there. The field that declares it is `resultType`, according to SEP-2663 (Model Context Protocol Tasks Extension, created 2026-04-27), a Final proposal preserved as a record of the accepted design rather than the current specification.